**Once the CEO has learned to build with AI, what does Canto's Wain Kellum say comes next?**

Cultural work, in his telling. Kellum, CEO of the digital asset management company Canto, laid out the sequence in Anthropic's "Voice of the CEO" interview about the company's move to Claude-based agents. After a CEO becomes a builder, he said, three things follow: changing how people work, changing each leader's view of their own job, and putting measurements in place so progress can be tracked. He set no finish line for this effort and said, "The work is never done."